Reports made against Claude projects show up in the activity list that the Claude Compliance API serves from `GET /v1/compliance/activities`. To find out which project a report concerned, read the tagged ID in the entry's `claude_project_id`, which looks like "claude_proj_01HX...". The activity type to look for is `claude_project_reported`. An excerpt, with `actor` and the other fields left out:

```json
{
  "type": "claude_project_reported",
  "claude_project_id": "claude_proj_01HX..."
}
```